# Decision guide: where does my MCP idea belong?

The Model Context Protocol (MCP) project handles different kinds of ideas through different routes. Match your situation to one of the cases below.

**You see a problem but have no solution yet.** Take it to an Interest Group. Interest Groups use open discussion to identify and articulate the problems that MCP should address. The project's public Discord server at https://discord.gg/modelcontextprotocol has open chats for them. Some communications may happen in private channels, which the project is permitted to have.

**The problem is understood and something has to be built or written.** That work suits a Working Group. Working Groups develop concrete solutions, and their deliverables include implementations and Specification Enhancement Proposals (SEPs). Together with Interest Groups, they are the two structures around which MCP collaboration is organized.

**Your idea changes the MCP specification.** It must be submitted as a SEP. The project relies on SEPs as its primary way to propose major new features, gather input from the community and document design decisions. Read the SEP Guidelines for the full process, the required format and the status workflow.

**Your idea changes how the project is governed.** A governance amendment follows a separate path. Only Lead Maintainers, the project's final decision makers, can propose one. It takes effect with the approval of two-thirds of all Core Maintainers, the group that steers project direction, and it also needs approval from LF Projects, LLC.